**Q: Since a skill entry already has a `uri` pointing to `SKILL.md`, I figured the `resources` array is only for the extra files. Right?**

The example entries in SEP-2640, the MCP Skills Extension proposal created on 2026-04-23, show otherwise. In a `skills/list` result, `SKILL.md` appears in `resources` alongside the supporting files, with its own digest and size:

```json
{
  "uri": "skill://acme/billing/refunds/SKILL.md",
  "frontmatter": {
    "name": "refunds",
    "description": "Process customer refund requests per company policy",
    "license": "Apache-2.0"
  },
  "resources": [
    {
      "uri": "skill://acme/billing/refunds/SKILL.md",
      "digest": "sha256:b2c3d4e5...",
      "size": 3871
    },
    {
      "uri": "skill://acme/billing/refunds/examples/email.md",
      "digest": "sha256:c3d4e5f6...",
      "size": 962
    }
  ]
}
```

The same URI occurs twice: once as the entry's `uri` and once as a file. The digests are abbreviated SHA-256 values. SEP-2640 is a Final, historical record, and the current MCP specification governs later changes.